The Zoom Mail reference, `zmail-sdk.md`, is a file in the `zoom-apps-sdk` skill of the partner-built Zoom plugin, a Claude plugin kept in the anthropics/knowledge-work-plugins repository on GitHub. Its Limitations table names four constraints on Zoom Mail integration. The first is an account requirement (Zoom Workplace Pro+ with Zoom Mail), and the second is an email format requirement (RFC 2822 compliant, base64 encoded). The third restricts plugin context, since Zoom Apps SDK mail features only work in the Mail tab. The fourth covers HTML in the mail editor, which must comply with Tiptap specifications.